**How much text a Bedrock agent definition can hold**

A system prompt for a Claude Managed Agents agent on Amazon Bedrock may run to 100,000 characters, sent in `system`. A summary of the agent's job is capped at 2048 characters and goes in `description`. The agent's human-readable label needs between 1 and 256 characters and goes in `name`. Up to 16 key-value pairs of your own fit in `metadata`, where a key has at most 64 characters and a value at most 512. All four are body fields of the beta `POST /anthropic/v1/agents` endpoint.